Amara wants the reviews on her data pipeline project to follow a team rule: every database migration must be reversible. She searches her disk for the file that holds the instructions behind Claude Code's `/code-review` command, planning to add a line, and finds nothing.

No such file exists. `/code-review` is a bundled skill, meaning that its instructions are built into Claude Code. It has no `SKILL.md` file on disk to open or edit.

Project rules belong in a `REVIEW.md` file. Amara adds her migration rule there, and that gives reviews a project rule to follow. She keeps running `/code-review` as before. If she wants to test the `REVIEW.md` change before merging it, the `/eval-builder` command in Claude Code does that.